**A coworker mentioned something called Claude Whiteboards and I nodded along, but I have no idea what it is. Is it a separate app, or part of Claude?**

It is part of Claude. Claude Whiteboards is a feature in which a team brainstorms with Claude on one shared board. In Anthropic's changelog entry announcing its general availability, the product is listed as Claude and the feature category is listed as Artifacts. The entry sums it up as the place "where your team brainstorms with Claude on a shared board." Claude can work with what is on that board, for example by grouping everyone's notes by theme.